For the launch of a new skincare line, Yuki has a set of product photos meant for Meta and a plan to appear in people's TikTok feeds. She is comparing tools and needs to know which campaign types are covered on each of those two platforms.

Adspirer Ads Agent, a plugin in the Claude marketplace, describes the two separately. On Meta Ads, it supports image campaigns and carousel campaigns, together with audience management. On TikTok Ads, it covers in-feed campaigns and asset validation. Yuki's photos therefore fit the image or carousel campaigns on Meta, while her TikTok plan falls under in-feed campaigns. Both platforms are managed through natural language in the same Adspirer plugin, which also works with Google Ads and LinkedIn Ads.